**We run Claude through Bedrock and Foundry in PHP. I can just attach the refusal fallback middleware there too, can't I?**

Not on those clients. In the Anthropic PHP SDK, `RefusalFallbackMiddleware` retries refused requests on a fallback model, but the calls that it retries are `->beta->messages` calls. `MantleClient` (Amazon Bedrock) and `Foundry\Client` (Microsoft Foundry) have no `->beta` through at least SDK version 1.22.0, so the retry has to be written by hand. Check whether `$message->stopReason === 'refusal'`, and if so, send the request again with your fallback model. Use the provider's own model ID when you do. On Bedrock, for instance, model IDs take an `anthropic.` prefix.